**Q: `claude mcp list` shows the repo's server as pending, so it won't connect when I run `claude -p` there. Correct?**

Incorrect: the pending status doesn't protect you in that mode. In a `claude -p` or SDK session in a folder you never trusted, Claude Code connects the servers defined in the project's `.mcp.json` without asking, whether they're approved or not. Running `claude mcp list` in the same folder still reports such a server as pending, so its output doesn't tell you what `claude -p` will connect. The SDK has one extra condition: it loads these servers only when `settingSources` includes project settings. To keep `claude -p` from reading `.mcp.json` at all, pass `--setting-sources user`, which also makes it skip the project's settings files.